A developer named Hana loads records of Claude Code agents' Slack permissions into a dashboard. Her validation step discards any row with a blank channel, on the assumption that it is bad data, and the dashboard now omits the broadest permissions.

Those rows are valid. In the Claude Compliance API (`GET /v1/compliance/activities`), an empty `slack_channel_id` means the entire Slack workspace instead of a single channel. In `ccr_agent_slack_access_scope_created`, which records access beyond an agent's assigned channel, the grant covers the workspace. In `ccr_agent_slack_access_scope_deleted`, the revoked grant covered it. In `ccr_agent_slack_binding_created`, which records assignment as the dedicated agent, the agent was assigned to the whole workspace.

```json
{ "agent_id": "cagt_01HX...", "slack_channel_id": "", "slack_team_id": "T01ABC..." }
```

Hana should keep such rows, display "entire workspace", and use `slack_team_id` to name the workspace.